Creating a page, updating content, redesigning a section and publishing a site are four website tasks that can be carried out entirely from the terminal, using a connection over MCP (the Model Context Protocol) to a website-building platform. The platform is Flint's, and the connection is made by the Flint plugin in the Claude plugin marketplace, whose listing describes doing this work "all without leaving your terminal."